Title tags, meta descriptions and JSON-LD schema that have been checked against length and keyword rules can be produced in Claude through the Rampify plugin. A related job, auditing the content of a page against its target keywords, is handled by Rampify as well. Both functions are part of what Rampify lists in the Claude marketplace for SEO and AI search visibility.